Some Claude request settings become part of the prompt, so altering them changes what prompt caching can match. For one such setting, the messages cache is lost on every model, and the tools and system caches are lost as well on models that place the setting ahead of those sections. The setting is the thinking configuration: the mode, plus `budget_tokens` when extended mode is used.